**Upgrading a config full of defaults**

A commercial-legal config marked `[DEFAULT]` in most places was produced by answering only the questions on role, practice setting, integrations and playbook side. Two commands fill it in later: `/commercial-legal:cold-start-interview --full` runs the entire interview, and `/commercial-legal:cold-start-interview --redo <section>` repeats one part. The closing message notes that output that feels off is usually a default to tune. Such a config is the result of the quick start path in the cold-start-interview skill, from Anthropic's claude-for-legal repository.